An architect who subscribes to Claude Max avoided the newer names in the model picker because he feared a surprise bill. He can select Claude Fable 5.2, Fable 5.1, or Fable 5 without paying more, up to a ceiling. On Max plans, Ultra plans, premium seats on Team plans, and premium seats on legacy seat-based Enterprise plans, Fable models come as a standard part of the plan. Up to 50% of the weekly usage limits can go to them at no extra cost.

One caution matters for planning his week. These three models draw on the plan's regular weekly usage limits, and they consume those limits faster than other Claude models do.